# Walkthrough: a market-briefing service on the Claude API Java SDK

Suppose a Java service searches the web for a customer, produces a briefing file with Agent Skills, and returns that file. Every feature involved is non-beta, so requests use `client.messages()`.

**1. Identify the customer.** Call `client.userProfiles().create(...)` and keep the profile id that comes back. An existing profile is fetched with `.retrieve(id)`, and `.list()` returns the profiles. The id is attached to the request builder:

```java
MessageCreateParams.builder()
    .userProfileId(id)
```

**2. Add web search.** The class depends on the model and the platform. `WebSearchTool20260318`, in `com.anthropic.models.messages`, is a variant with dynamic filtering for Claude 4.6 and later models, including Fable and Mythos. A service that runs an older model, runs on Vertex, or uses a Foundry deployment hosted on Azure picks `WebSearchTool20250305`.

**3. Add Agent Skills.** Three types are involved: `ContainerParams`, `SkillParams` and `CodeExecutionTool20260521`.

**4. Find the file ids.** For each content block in the response, call `block.bashCodeExecutionToolResult()`. On that result `r`, call `r.content().bashCodeExecutionResultBlock()`, and then `.content()` on what it yields. Each item there has a `.fileId()`. The loop should inspect `block.codeExecutionToolResult()` as well as the bash result.

**5. Download the briefing.** Pass each id to the files client:

```java
client.files().download(fileId)
```